Half a sentence sits on screen, nothing is added to it for a while, and then the whole reply arrives as one `agent.message` event. In Claude Managed Agents (beta), that sequence is consistent with a busy server dropping the remaining live-preview deltas for the event. What the client accumulated is an unbroken opening portion of the text, and it must not be used as the final answer; the buffered message, which comes complete, replaces it. The limitation behind this behavior is labeled best effort.